**"Download your data" isn't offered to every Claude account**

"Download your data" usually appears on the step after "Start fresh," the option that lets a member of a Claude Team or Enterprise organization close their personal account without moving work. It provides a copy of chats, projects, and memory. If you don't see it on that step, a download isn't available for your account. Continuing still closes the personal account permanently, and its data will be deleted per Anthropic's data retention practices.